`users` and `members` name two different kinds of membership in the Claude Admin API. `users` means the members of the organization: the path is `/v1/organizations/users`, the Python SDK accessor is `client.beta.organization.users`, and the methods are `list`, `update` and `remove`. `members` means the members of one workspace: the path is `/v1/organizations/workspaces/{id}/members`, the accessor is `client.beta.organization.workspaces.members`, and the methods are `add`, `list`, `update` and `remove`.

```python
for user in client.beta.organization.users.list(limit=10):  # limit is the page size
    print(user)
```